Revoking Anthropic's grants comes last, never first, when you stop using a Google Cloud bucket that holds Sealed Safety Data. Before that, all workspaces must be moved off the bucket, and you must check that nothing new is being written to it. Next, pipelines that apply the setup file are halted, and the Anthropic account team gives its confirmation. Only Anthropic's grants are removed at that point. This fixed order applies to customer-owned storage in Enterprise Frontier Safeguards (EFS, in beta), and departing from it risks data loss.